The name `anthropic.advisor` is off limits for listed agents whenever a Claude Managed Agents (beta) agent has its advisor enabled. The advisor is the model that the session's primary thread consults mid-turn, and enabling it through the `advisor` member of the `multiagent` block reserves that name. Listing an agent whose name is literally `anthropic.advisor` under that configuration returns a 400 error.